`"end_turn"` and `"tool_use"` are two values of `stop_reason`, the Claude Messages API response field that reports why a response stopped. With `"end_turn"`, the model reached a natural stopping point. With `"tool_use"`, the model called one or more tools, so a response with this value can involve several tool calls and not just one.

```json
{
  "role": "assistant",
  "stop_reason": "tool_use"
}
```